Rates for Claude Consumption Units belong to the pricing of Claude Platform on AWS, where Claude models run on Anthropic-managed infrastructure and the customer pays through AWS Marketplace. Anthropic publishes the pricing and the rates together at https://platform.claude.com/docs/en/about-claude/pricing#claude-platform-on-aws-pricing. Negotiated discounts and AWS Marketplace private offers don't transfer automatically between Amazon Bedrock and this platform, so commercial terms are arranged with an Anthropic account representative.